**Higher research costs, terse text, or tool calls with no plan**

Rising costs from extra reading with search or document tools, occasionally terse answers on detailed work like legal review, and agentic coding runs where tool calls begin before any stated plan can all follow a move away from Claude Opus 5.5. A prompt can adjust each one: request focused research, full detail, or progress updates, respectively. Introducing that prompt in new conversations leaves earlier turns unedited. All three tendencies belong to the working style of Claude Opus 5.6.